**Our CI box only has a bearer token, no API key. Will `drop_block_probe.py` work there?**

It will. The probe, which tests Claude's preserved-thinking check by replaying thinking blocks, calls `/v1/messages` and accepts either credential from the environment:

- `ANTHROPIC_API_KEY` is sent as the `x-api-key` header.
- `ANTHROPIC_AUTH_TOKEN` is sent as a bearer token.

Watch out if someone later adds an API key to that machine. With both variables set, the probe sends only the bearer token and the key goes unused. The tool is also first-party only: it cannot replay captures taken on Amazon Bedrock or Google Cloud Vertex AI, where you use the account's own client instead.